Anthropic's Claude Console includes a page named Billing, found at `platform.claude.com/spending/billing`. Claude API account holders use it for two tasks. The first is purchasing credits for the API, with a minimum purchase of $5 USD. The second is managing the account's payment methods. Standard accounts can pay with major credit cards, while enterprise customers can arrange invoicing and other payment methods.